**Q: A response in my PTC log shows 0 tokens in, 0 out. Bug?**

The same reading appeared in Anthropic's own successful example. In the Claude Cookbook tutorial on programmatic tool calling (PTC), published November 24, 2025, Claude wrote code in the code execution environment that called tools directly. In that run, on `claude-sonnet-4-6`, one response held nothing except eight `get_expenses` calls made by that code. It reported 0 input tokens, 0 output tokens and 0 total tokens.

Its neighbours were not zero. The previous response, where Claude wrote the script, reported 4,134 input and 539 output tokens. The following one, which included the script's output and new text from Claude, reported 4,751 input and 679 output tokens.